When a veterinary supply wholesaler opens a new warehouse team, a Python provisioning task should offer that team the company's stock-count plugin. The developer has a group ID and a plugin ID and needs to know which goes where.

The Python SDK method is `client.organization.plugins.installation_settings.update`, part of the Plugins API for Claude Enterprise organizations. It needs an Enterprise Admin API key with `write:plugins` and works on organization-owned plugins only. The target comes first as the positional argument, while `plugin_id` and `installation_preference` are keywords.

```python
client = anthropic.Anthropic()

setting = client.organization.plugins.installation_settings.update(
    "rbac_group_01F3xQqQzXyWvUtSrQpOnMlK",
    plugin_id="plugin_01Hq3vX8kZcN2mB7pR4tY9wL",
    installation_preference="available",
)

print(f"plugin_id: {setting.plugin_id}")
print(f"installation_preference: {setting.installation_preference}")
```

Despite its name, `update` also creates the setting if the group has none. The target can instead be `"organization"`, which sets the organization-wide value and stops the plugin from inheriting its marketplace's default.